# Reading one Bedrock error message, phrase by phrase

A developer calling Claude Opus 5 on Amazon Bedrock's `bedrock-runtime` endpoint may receive this HTTP 400 response:

```text
Invocation of model ID anthropic.claude-opus-5 with on-demand throughput isn’t supported. Retry your request with the ID or ARN of an inference profile that contains this model.
```

**"model ID anthropic.claude-opus-5"** echoes what the request sent: a base model ID with nothing in front of it. The spelling is correct. Most Claude base IDs on Bedrock follow `anthropic.claude-{family}-{version}` and end there, as in `anthropic.claude-opus-4-7` or `anthropic.claude-haiku-5-5`. Claude Opus 4.6 is one that departs from the pattern, with `anthropic.claude-opus-4-6-v1`.

**"isn't supported"** describes the outcome in most AWS regions, where an unprefixed base ID fails. It isn't universal: a model's card among AWS's Anthropic model cards can show regions in which the base ID works on its own.

**"the ID … of an inference profile"** names the first remedy. An inference profile ID is a prefix, a period and the base model ID, so the retry can send `global.anthropic.claude-opus-5`.

**"or ARN"** names the second. The profile's full ARN is accepted wherever its ID would go:

```text
arn:aws:bedrock:{region}:{account-id}:inference-profile/{inference-profile-id}
```

**"that contains this model"** means the profile has to exist for that model. AWS's Anthropic model cards list each model's inference profile IDs along with the regions where each works. AWS adds prefixes over a model's life, so a card can differ from the prefix table that Anthropic publishes.